Getting scored opportunities, one-line risk explanations and a doc for a Monday meeting out of Claude Cowork takes a single request, and it works with or without the Sales plugin. The wording that Claude Academy offers as its sample pipeline review prompt is this:

```
Score each open opp in this week's pipeline on stage hygiene, whether there's a real next step, and how long it's sat in stage. Flag the at-risk deals and say why in one line each, then write the manager-ready review doc for our Monday pipeline meeting.
```